The example "Thread to PR" setup in the Claude Tag guide for startups (November 13, 2026) shows how a team could have Claude turn Slack threads into draft pull requests. Its channels include #quick-wins, #bug-bash, #product-feedback, #feature-requests, #ux-papercuts, #tech-debt and #design-polish. The connectors, which link Claude to a team's tools, are GitHub, GitLab, Linear, Jira, Confluence, Notion, Figma and Sentry. Under threads and routines it lists one request per thread, a weekly backlog sweep, a daily PR roundup and a weekly shipped recap.